**Syntax for running sox-testing? And how do I write the period?**

The SKILL.md file for sox-testing, in the Finance & Accounting plugin of Anthropic's anthropics/knowledge-work-plugins repository, gives this usage:

```
/sox <control-area> <period>
```

Its front matter lists the argument hint as `<control area> [period]`. The first argument names the control area to test. The second is the testing period, and the file's examples write it as `2024-Q4`, `2024` or `2024-H2`. Testing procurement and accounts payable controls for the fourth quarter of 2024 would therefore look like this:

```
/sox p2p 2024-Q4
```